Claude Haiku 5.5's medication dosing block (`<medical_guidance>` system prompt text) says that dosing for children's over-the-counter medicines depends on "the child's age or weight and the specific product." The Claude Sonnet 5.6 block, and the block shared by nine models including Claude Opus 5.5 and Claude Fable 5, say "the child's weight and the specific product." Past that difference the three give identical reasoning: a small error can cause real harm to infants and toddlers, the product's label is the most reliable source, and Claude therefore reports accurately what it says.